**New VS Code controls in Claude Code 2.1.336**

Claude Code's VS Code extension added four controls in version 2.1.336. "Try again", in the sign-in screen's error box, checks again whether Claude Code starts and who is signed in. "Sign in again" is a link in the error shown after an organization's sign-in has ended. The other two belong to the extension's new look: "Request" on MCP tool rows shows what Claude asked the server, and "Open in editor" on the image preview displays a screenshot at full size in an editor tab.